Twice a day, the developer of a snowplow dispatch tool copies route data off an office machine and pastes it into prompts for Claude, because that machine accepts no connections from the internet. He would rather have Claude call the route tools directly.

MCP tunnels on Claude Platform are built for that case: they let Claude call a private MCP server, meaning a server that offers tools to Claude. In the MCP tunnels quickstart, the sample server becomes reachable from Claude at this address, while nothing listens on a public port:

```
https://echo.<your-tunnel-domain>/mcp
```

He can't start right away, though. On Claude Platform the feature is in research preview, so trying it begins with an access request at https://claude.com/form/mcp-tunnels. Claude Enterprise is covered by its own guide, MCP tunnels in Claude Enterprise.